**Questions and answers: the Claude Academy tutorial on AI policy for nonprofits**

*What situation does the tutorial cover?*
"Claude for nonprofits in action: AI policy" is about a development associate with thank-you letters ahead of her. She wants to know, in her words, "Can I put our donor list into Claude?"

*Why does she ask before doing anything else?*
Donor information is something she handles with care. For that reason the question comes ahead of connecting any tools and ahead of sharing the list.

*Where does Claude look for the answer?*
In the tutorial, Claude turns to the AI use policy that belongs to the associate's own organization. After checking it, Claude tells her what the policy says about what she asked, whether the matter is connecting tools or sharing donor information.

*Is the policy consulted once or more than once?*
More than once. Every time the associate asks, Claude checks the policy again.

*Do the letters get written?*
Yes. The list is shared once the policy has been checked, and Claude then drafts a thank-you letter for every donor on it.

*Who would recognize their own work in this tutorial?*
A nonprofit staff member who has donor letters to produce, whose organization has an AI use policy, and who wants to know what that policy says before giving Claude a donor list is in the same position as the associate.